Zero data retention (ZDR) for end customers is offered when a company runs its eligible customers' requests on Claude models that require data retention. The timing rule is that the company completes the setup steps before offering an end customer ZDR on those models. One exception exists: if Anthropic has given the company a later date for a specific model, the steps for that model are due by that date instead. Even with such a date, the company might need to accept the terms before it arrives.